**Q: I assume that changing a Claude API telemetry destination is a PATCH or PUT on its URL, as in most REST APIs I've used. Correct?**

No, the update is a `POST`. The Claude API's beta Telemetry Destinations endpoints use the destination's own path for both updating and deleting a registered OpenTelemetry destination:

```
POST   /v1/organizations/telemetry_destinations/{destination_id}
DELETE /v1/organizations/telemetry_destinations/{destination_id}
```

The `POST` can change the destination's settings, its state (enabled or disabled), or which workspaces it covers. The `DELETE` removes the destination, and the destination's workspace list is deleted along with it.